**Pull request review: a PHP chat backend moving to Claude API version `2026-10-21`**

A teammate upgraded the Claude PHP SDK, in which each message role now has its own class: `UserMessageParam`, `AssistantMessageParam`, and `SystemMessageParam`. These lines were left untouched:

```php
$a = MessageParam::with(content: 'Summarize my order', role: 'user');
$b = MessageParam::with('Summarize my order', 'user');
function append(MessageParam $message): void {}
```

**First line: approved.** `MessageParam::with()` survives the upgrade, as does `BetaMessageParam::with()`. Each one hands back the class that matches `role`, so `$a` is a `UserMessageParam`. Named arguments do not depend on order, and this call can stay as written.

**Second line: blocking.** `role` has moved to the first position, so these positional arguments are backwards. PHP throws `UnhandledMatchError` here, and PHPStan gives no warning about it. Had `content` been a list, or `role` an enum case, the old order would produce a `TypeError` instead. Either swap the two arguments or call `with()` on the class for the role, which has no `role` parameter.

**Third line: blocking.** Nothing is an instance of `MessageParam` now, so this signature throws a `TypeError`. A return type that names it fails the same way, and any `instanceof MessageParam` check comes out false.

```php
$b = UserMessageParam::with('Summarize my order');
function append(UserMessageParam|AssistantMessageParam|SystemMessageParam $message): void {}
```

**Elsewhere in the diff.** One helper relabels a message by passing a `Role` enum case to `withRole()`. That method accepts only the string now and throws a `TypeError` for a case. To change a message's role, build the class for the new role. The test fixtures are arrays with a `Role` case under `'role'`, which still run, but PHPStan reports them. Please write the string there.